# Timeline: Claude Code from 2.1.292 to 2.1.294

**2.1.292.** Plugin installation took one command fewer. With `--marketplace <source>`, `claude plugin install` added the marketplace when necessary, applying the policy checks that `claude plugin marketplace add` applies, and then installed the plugin from it.

**2.1.293.** This release brought a new model, undid two earlier changes and adjusted several surrounding products.

- Claude Haiku 5.5 (`claude-haiku-5-5`) arrived and became the default Haiku model on the Anthropic API. It has a 1M context. Its price is $0.10/$0.50 per Mtok (million tokens), rising to $0.50/$2.50 for prompts over 100K.
- A change from 2.1.281 was reverted. It had altered the auto mode denial message to tell Claude that a denial covers the outcome, not only the exact command.
- A fix from 2.1.290 was reverted too. It had addressed cloud sessions that stayed asleep after a container restart lost a pending `/loop` wakeup or scheduled task. With the revert, Claude was no longer told and the session stayed asleep.
- In artifacts, Claude began pinning libraries to exact versions that are two weeks old or older.
- Claude Tag admin settings allowed 50 channel rules instead of 20, per workspace and on the organization-wide Slack page. Claude in Slack also stopped posting its intro when joining announcement channels, the ones where only admins can post.

**2.1.294.** The release listed one change. It improved the judging of `prompt` hooks on Stop and SubagentStop that are phrased as instructions, such as "Carry on if the build is broken", making Claude less likely to stop early.